**Same person, two bills, two possible profile IDs**

One user of your product can trigger Claude API requests that their company pays for and others that you cover. In Linked billing (beta), the company-paid ones carry the linked organization profile's ID, while yours may still carry the individual's. If Anthropic has limited your organization to billing customers, requests that you pay for are refused with `linked_billing_required`. In the Python SDK, the ID goes in `user_profile_id`; leaving out `billing_policy`, as here, means you pay and the beta header is optional:

```python
import anthropic

client = anthropic.Anthropic()

message = client.messages.create(
    model="claude-opus-5-6",
    max_tokens=1024,
    messages=[{"role": "user", "content": "Hello, Claude"}],
    user_profile_id="uprof_01HV9Z",  # the person's own profile
)
```